"Building with Claude Code: Inside Notion's AI development workflow" is a webinar listed on claude.com and offered on demand. It showcases Notion's partnership with Anthropic in what its description calls "shaping the future of AI-assisted development." The featured speakers come from both companies: Wyatt Horan, Applied AI at Anthropic, appears with Ben Kraft, MJ Felix and Sharabesh Ramesh of Notion.